**Q: I assumed that building with the commerce-builder plugin gets me authentication out of the box. Is that so?**

No, that work is yours. According to the README of commerce-builder, the Claude Code plugin in Anthropic's anthropics/commerce-agents repository, authentication is wired by the deployment, and so are the memory controls a deployment owes its users. The repository's `docs/safety.md` lists them. This matches the repository's main README, which says that business rules, authorization, and compliance are the deployment's.